A game studio runs build-triage agents in two places: a Kubernetes cluster whose sandboxes use the egress gateway, and a Docker Compose stack with hand-written Compose files. Both run self-hosted Claude Managed Agents 0.15.0. In a rehearsal of the move to 0.20.0, `helm upgrade` fails on the cluster, and the new Compose stack can't find the studio's files.

Each symptom matches a setup-specific change for upgrades from 0.15.0 or earlier.

On Kubernetes with `egress.mode: gateway`, the sandbox values file (such as `cma-values.yaml`) must name the server's Services. Without those names, `helm upgrade` fails.

On Docker Compose, a deployment with its own Compose files or mounted files must update the earlier Compose paths. If the old paths remain, the new stack doesn't find those files.

The studio makes the first edit for the cluster and the second for the Compose host.